Picking a Fable model for a task that must return schema-conforming JSON leaves three choices on Claude Platform: `claude-fable-5`, `claude-fable-5-1` and `claude-fable-5-2`. Picking a Mythos model leaves four: `claude-mythos-5`, `claude-mythos-5-1`, `claude-mythos-5-2` and `claude-mythos-preview`. Any of them can be given a JSON schema in the request, for example one describing feedback categories, and will respond in JSON that follows it. The feature that these models support is structured outputs.